**If the Claude API diagnoses prefix breaks itself, why bother diffing requests? I'd rather just replay everything.**

You need the diff and the code read for two jobs. A prefix break happens when your harness edits the `system` prompt, `tools` or earlier messages, which invalidates later thinking blocks on preserved-thinking models like Claude Opus 5.5. Replays exercise the model and cost money, so comparing consecutive request bodies and reading the harness code beforehand tells you where to look before you spend.

The second job comes afterwards. The API's diagnosis names the shape of the edit, for example `pattern=first_message_rewritten`. The diff and the code read are what take you from that shape to the line in your harness that made the change.